**Q: My notes say a prompt cache keep-alive ping needs `max_tokens: 1`. Doesn't the model have to output something for the cache to refresh?**

Not in Anthropic's measurements on Claude Fable 5.1. The runs of August 26, 2026 kept the 5-minute cache warm by resending the unchanged prefix with:

```json
"max_tokens": 0
```

Every one of those requests that received an answer refreshed the cache, and its response showed no output tokens.

Your value matches the earlier runs of August 23, 2026, which did send keep-alive requests with `max_tokens: 1`. On the 20-issue triage schedules, the per-session costs from the two dates were within 6% of each other.